**I'm fairly new to this and just came across the 1Password Developer Tools plugin for Claude. If I ask it to bring in my existing .env file or save a new token, that falls under the `1password-environments` part, doesn't it?**

It does. The `1password-environments` component manages secrets in 1Password Developer Environments, and its description in the Claude marketplace covers both of those requests. It is described as being for use when the user asks to import or mount a .env file, or to store an API key or token. The same description names two other kinds of request: listing or creating an Environment, and viewing or adding the secrets in an Environment.